If the path to a Claude Code plugin's hooks leads to a location where no file exists, there are two remedies: put the file there, or change the path so that it points at the real file. Claude Code reports this load failure in the `/plugin` **Errors** tab or in `claude plugin list`, printing the missing location as `Path not found: <path> (hooks)` or `hooks path not found: <path>`.